An aquarium's signage project covers six hundred species, and every label must put the Latin name in italics. The main agent was told so, yet a scattering of labels written by its helpers come back plain.

With dynamic workflows in Claude Managed Agents (beta), the agent writes the prompts for the agents its workflow defines, so a rule reaches them through those prompts. For a rule every agent must get, the system prompt says so explicitly:

```text
Put every Latin species name in italics. State this to every agent word for word.
```

After the next run, search the workflow for the rule's words. The API returns the workflow on no stream or endpoint, so reading it means asking the agent to print it, which is a paid turn and yields the agent's copy. The prompt change is applied with `agents.update()` and reaches new sessions that pin no version.